A freelancer setting up a bakery chain's ordering chatbot installed the `ant` CLI on a fresh laptop, and his very first Claude API login was an admin one. The chore is finished, he wants the admin login out of the default seat, and `ant profile list` shows nothing else to switch to.

A login that names a profile (a stored login) makes that profile active, and the normal remedy is `ant profile activate <profile>` with another one. His case is the exception, since no other profile exists, so he runs:

```sh
env -u ANTHROPIC_BASE_URL ant auth logout --all
```

`ant auth logout --all` removes every profile and every credential, so the privileged profile can't remain active. The `env -u` prefix drops `ANTHROPIC_BASE_URL`, which might name a proxy or gateway. Anyone who has a second profile should activate that one and skip this command.